A reviewer at a video game studio is reading a pull request meant to shut off long-lived keys for the service that writes quest dialogue with Claude on Amazon Bedrock. The author copied one Deny statement twice, so both copies name `bedrock:CallWithBearerToken`.

That leaves the `bedrock-mantle` endpoint uncovered. Long-term bearer tokens (Amazon Bedrock API keys) work on both Bedrock endpoints, and each endpoint has an IAM action and a condition key of its own:

| Endpoint | Deny this action | Test this condition key |
| --- | --- | --- |
| `bedrock-runtime` | `bedrock:CallWithBearerToken` | `bedrock:bearerTokenType` |
| `bedrock-mantle` | `bedrock-mantle:CallWithBearerToken` | `bedrock-mantle:bearerTokenType` |

The corrected policy has one Deny statement per row. In each, `Resource` is `*`, and `StringEquals` requires the condition key to equal `LONG_TERM`. Note that the prefix for `bedrock-runtime` is plain `bedrock:`.